# Worked example: pushing policy changes into running Claude Code sessions

An administrator has deployed a program at `/usr/local/bin/claude-policy` that computes Claude Code managed settings from a remote service. Developers keep sessions open all day, and the administrator wants a policy change to arrive within about five minutes.

**Step 1: name the program.** `policyHelper.path` tells Claude Code which executable to run. Nothing fills it in by default, so any `policyHelper` object must include it.

**Step 2: notice the default.** With `refreshIntervalMs` unset, Claude Code runs the helper once at startup. A session opened in the morning would keep the morning's policy.

**Step 3: convert the interval.** `refreshIntervalMs` is an integer in milliseconds. Five minutes is 5 × 60 × 1000, or `300000`. The value `0` disables refresh, and every other value must be `60000` or more, so one minute is the shortest interval available.

**Step 4: write `managed-settings.json`.** Adding `"timeoutMs": 5000` gives the helper a 5-second timeout.

```json
{
  "policyHelper": {
    "path": "/usr/local/bin/claude-policy",
    "timeoutMs": 5000,
    "refreshIntervalMs": 300000
  }
}
```

**Result.** Claude Code re-runs the helper in the background every five minutes. When a refresh succeeds, its output replaces the previous managed settings, and the developer doesn't restart anything. When a refresh fails, the session carries on under the policy that it already has.

One condition applies to the whole setup: when server-managed settings deliver the policy at launch, they take precedence and the helper doesn't run.